`Validation failed` is the verdict line that Claude Code's `claude plugin validate` command prints when it finds an error, and the command then exits `1`. A longer variant, `Validation failed (--strict treats warnings as errors)`, appears when the run used the `--strict` flag and turned up a warning. That case also exits `1`, so the verdict text is what distinguishes an error from a warning promoted by `--strict`.